**My rotation script writes the certificate first and the key a moment later. What happens if Claude Code reads them in between?**

It keeps using the previous pair. Claude Code re-reads its mutual TLS (mTLS) client certificate and key after a connection-level failure on an API request, a behavior present from v2.1.232. If that re-read lands in the middle of your rotation, for example picking up a new certificate with an old key that doesn't match it, Claude Code holds on to the pair it loaded earlier and tries reading the files again on the next failure. Have your script replace the files at the same paths that `CLAUDE_CODE_CLIENT_CERT` and `CLAUDE_CODE_CLIENT_KEY` already name.